**Telemetry destinations in Anthropic Java SDK 3.23.0**

Telemetry destinations became supported outside beta in Anthropic Java SDK 3.23.0 (2026-12-16). The release removed deprecated fields from the beta resource, which stopped sending a beta value by default and took on the same fields as the generally available API. `last_error`, `last_error_at` and `last_success_at` are read under `delivery_health.traces` instead of directly under `delivery_health`. The API's response to a delete has `telemetry_destination_id` instead of `id`.